**When a memory version ID is guaranteed on a compliance activity**

Whether an agent memory record in the Claude Compliance API feed (`GET /v1/compliance/activities`) is sure to carry a version ID such as "memver_01HX..." depends on the activity type. An edit to a memory's content or path, `platform_memory_updated`, may leave `memory_version_id` out. A redaction record must include it, together with the owning memory's `memory_id` (for example "mem_01HX...") and the `memory_store_id`, while `workspace_id` may be missing. The activity type with all three IDs required is `platform_memory_version_redacted`.